`pinterest-ads-ab-test` is one of the 12 read-only skills in Pinterest Ads Optimizer - Automations.app, a plugin in the Claude marketplace. Its listing gives it two jobs: designing a Pinterest Ads split test, or interpreting one. A split test, also called an A/B test, compares variants against each other, and the skill covers tests of creative, targeting or optimization.